Sign in with Claude (beta) does not always require the user to have a Claude organization. When a sign-in asks only for the account identifier, email address and name, a user without an organization can complete it. There is one exception: if the app is limited to the developer's organization, this exemption doesn't apply.